**Which tag value a usage row shows: chat or Project**

Whether usage has a `claude_project_id` decides where its tag value comes from. Outside a claude.ai Project, the row reports what was set on the chat or session. Inside one, the Project's own value is used, with null appearing when the Project lacks that key. Tagging a chat or session while it is in the Project is not dependable, since that value may or may not count. This resolution applies when grouping by `tags.claude_apps[<key>]` on the Claude API's Get Token Usage By Dimension endpoint (beta), `GET /v1/organizations/analytics/usage`.